Before launching a warehouse inventory assistant on Google Kubernetes Engine (GKE), a platform engineer reviews the loose settings he used to get keyless Claude API calls working in a prototype. He wants a checklist of what to tighten.

The place to look is the federation rule in Workload Identity Federation, the resource that decides which Google-signed identity tokens can be traded for Claude API access tokens. Its `match` block should be locked to the narrowest scope that fits the use case. Four settings do this:

- `claims.sub` holds the service account's full numeric unique ID, with no `subject_prefix`.
- `claims.email` holds the readable service account address.
- `audience` equals the exact value requested from the metadata server, such as `https://api.anthropic.com`.
- On GKE, for tokens requested with `format=full`, a `condition` such as `claims.google.compute_engine.project_id == "my-project"` limits the rule to one project's nodes.